Transcripts and Safety Cases follow a platform-dependent storage rule in Enterprise Frontier Safeguards (EFS, beta). A Transcript is a readable copy of a prompt and response, and Safety Cases are items that the customer's team reviews. Putting them in a customer-owned bucket is optional on Claude Platform and required on Claude Models on Google Cloud (Anthropic managed). Sealed Safety Data, meaning prompts, responses, and model reasoning encrypted in Anthropic's format, has no such split: it needs customer-owned storage on both of those platforms.